A commercial counsel finishes reviewing a software subscription and notices that the team already tracks a contract with the same vendor. He wonders whether the new renewal date will overwrite the old one or sit beside it.

In the commercial-legal plugin of Anthropic's claude-for-legal repository, Mode 1 of the renewal-tracker skill handles this. When the saas-msa-review or vendor-agreement-review skill finds a renewal clause, it hands off a record, and renewal-tracker tells Claude to append that record to the renewal register, the file that holds each contract's renewal details. If the counterparty already has an entry, Claude is to ask whether the record is a replacement (a renewed agreement) or an additional agreement. The counsel's answer settles it. The register lives at:

```
~/.claude/plugins/config/claude-for-legal/commercial-legal/renewal-register.yaml
```